**Tokens still in the request are the server's to count**

Anything that stays in the `messages` you send, including a summary your code wrote to stand in for older exchanges, is tallied by the Claude API. Your own tally handles only what the server can no longer see: the usage of all messages dropped up to now. If dropped messages used 45,000 tokens, the spent figure is 45,000 regardless of the summary's length. Subtracting it from `total` yields `task_budget.remaining`, a field of the task budgets beta (header `task-budgets-2026-03-13`).